Picture a Messages API request that has a valid key and an allowed route to `api.anthropic.com`, yet is refused. In Claude Managed Agents (beta), this happens when the request starts in a cloud sandbox with `limited` networking and its key belongs to a Claude organization other than the one running the session, for instance the company's second organization. The Claude API accepts such a request before December 14, 2026. Once the restriction applies, the response has status 403 and this text:

```text
Access restricted by network policy. Contact IT Administrator.
```